A team that hosts its own npm, PyPI, or other package registry may want installs in Claude Code's auto mode to go through it. When the auto mode classifier knows about that private registry, it blocks installs that skip it and go to a public registry instead. The classifier learns this from the Internal package registry entry of `autoMode.environment`.